**The `'betas'` key in raw calls (Claude API PHP SDK)**

`'betas'` is the array key that carries beta selections when calling `$client->beta->messages->raw` in the Claude API PHP SDK. Apart from that key, the beta accessor behaves like `$client->messages->raw`: its methods take one array of camelCase keys rather than named arguments, return the HTTP response, and yield the normal result through `parse()`. In the example, `$betas` holds the betas that the request uses.

```php
$response = $client->beta->messages->raw->create([
    'model' => 'claude-opus-5-6',
    'maxTokens' => 1024,
    'messages' => [['role' => 'user', 'content' => 'Hello']],
    'betas' => $betas,
]);
$message = $response->parse();
```